"The agent might need the web someday" is not enough reason to grant access in Claude Managed Agents. The test is the job description: if the job as described needs the web, the tool is enabled, and if the job is open-ended or general-purpose, both web tools remain disabled. Turning one on later is a matter of setting `enabled` to true in its `configs` entry of `agent_toolset_20260401`. The two tools this rule covers are `web_fetch` and `web_search`.

```ruby
# Ruby: a job that needs search but not fetch
configs: [
  {name: "web_fetch", enabled: false},
  {name: "web_search", enabled: true}
]
```